Rosa, a Python developer, builds a quarterly spreadsheet, slide deck and PDF with three separate Claude calls, and she copies each call's token counts into a note by hand. A running tally replaces that note. The Claude Cookbook notebook "Claude Skills for financial applications" (October 15, 2025; Anthropic Python SDK 2.0.0 or later, model `claude-sonnet-5-5`) starts a dictionary at zero, adds each response's `usage` values after every step, and prints input, output and combined totals at the end.

```python
pipeline_tokens = {"input": 0, "output": 0}

# after the Excel step; repeat for ppt_response and pdf_response
pipeline_tokens["input"] += excel_response.usage.input_tokens
pipeline_tokens["output"] += excel_response.usage.output_tokens

print(f"Total Input Tokens: {pipeline_tokens['input']:,}")
print(f"Total Output Tokens: {pipeline_tokens['output']:,}")
print(f"Total Tokens: {pipeline_tokens['input'] + pipeline_tokens['output']:,}")
```

Here `excel_response`, `ppt_response` and `pdf_response` are the API responses from the steps that used Claude's `xlsx`, `pptx` and `pdf` Skills.